**Why a ticking clock can coexist with prompt caching**

Prompt caching on the Claude API reuses a prompt's prefix, the opening portion that matches an earlier request. An agent loop suits it well. If you set a cache breakpoint at the end of each request and use the 5-minute cache lifetime, every request reads its predecessor's prompt from the cache and writes just the new material. Two cases write the entire prompt: the first request of an attempt, and a request that begins more than 5 minutes after the previous one.

A value that changes on every request looks like a threat to this pattern. The elapsed-time clock that Anthropic tested avoids the problem by only appending. Before each request, the first included, a marker in whole seconds such as `[elapsed 252s]` is added at the end of the newest `user` message. Old markers are kept, so the prefix still matches next time, and the system prompt stays as it was.

On the first request the marker is a text block of its own after the task. When the message carries tool results, the last result's text ends like this:

```
...final line of the tool's output

[elapsed 252s]
```

Anthropic ran the experiments on September 24, 2026, with Claude Opus 5.5 on the Claude API, default adaptive thinking, production safety classifiers on, and streaming with `max_tokens` at 128,000. The model's default effort is `medium`. The clock in those runs counted from the first token of the first response, not from the start of the task. Costs followed the caching pattern above at Claude Opus 5.5 list prices and covered model tokens alone.